**Q: I added a few debug prints to my local MCP server. They go to standard output like in any script. That's harmless, isn't it?**

It isn't harmless. A local Model Context Protocol server that uses the stdio transport should not log messages to stdout (standard out), because doing so interferes with protocol operation.

Send those messages to stderr (standard error) instead. On the stdio transport, the host application automatically captures everything the server logs to stderr. In a TypeScript server, that means a call like this:

```typescript
console.error(`Fetching report ${reportId}`);
```

The automatic capture applies to stdio only. For a server on the Streamable HTTP transport, the client does not capture stderr.